Tana's entry in the Claude marketplace lists ten tools whose names relate to retrieving context and working with items and documents:

```
contextRetrieval
getItemInfo
createItems
deleteItems
pinItem
moveDocuments
listEdges
manipulateTable
createArtifact
generateImageDocuments
```

Four of the names contain the word "item" or "items", and two contain "documents". Tana's description says that a connected user can bring typed documents into Claude as context and write new items back to the team's knowledge graph.